To learn which of several Claude models will get an application's work done soonest, a developer runs each one on the same eval through the Claude API and times tasks through to completion. Next to each timing goes a count of the output tokens that the model used per task, since one that writes several times as much can lose its speed advantage. The deciding metric in that table is seconds per completed task.